# Design note: adapting Anthropic's financial services plugins to a firm

Anthropic designed its financial services plugins for Claude as starting points, to be reshaped around how a particular firm works.

**Two routes to a customized plugin**

The first route is conversational: ask Claude to customize a plugin for your firm. Claude makes the changes and displays the outcome as a file card, and selecting Save plugin adds it to your account. The second route is direct: edit the plugin files in your own copy of the plugin repository.

**What can change**

- *Skill files.* Add the firm's terminology, processes, and formatting standards.
- *MCP connectors*, the links to data providers. Swap the existing ones or add new ones so they point at the providers the firm uses.
- *Workflow instructions.* Adjust them to reflect how the team actually does its analysis.
- *Slide layouts.* Run `/ppt-template` to teach Claude the firm's branded PowerPoint layouts.

**Why a non-programmer can own this**

The plugins are file-based. A skill can include executable scripts written in Python, JavaScript, or Bash, kept in a `scripts/` directory, but that directory is optional. Customizing a plugin remains possible without writing code or setting up infrastructure.

As an illustration, a head of research who wants house terminology in earnings notes and the firm's slide design in presentations could ask Claude to add the terms to the skill files, select Save plugin on the resulting file card, and use `/ppt-template` for the layouts.